Amara looks after tooling for a data science group that recently set up automatic AI reviews on its repositories. More teammates are using it each week, and she worries that the runs could one day bump into the provider's limits.

Her group runs the Claude Code GitHub Action (anthropics/claude-code-action), and its FAQ addresses this concern in one of six best practices: monitor Claude's token usage. The reason the FAQ gives is to avoid hitting API limits.

It helps Amara to know when her workflows run. A workflow with a `prompt` input runs in automation mode and executes immediately, without waiting for an @claude mention:

```yaml
prompt: "Review this PR for security vulnerabilities"
```

A workflow without `prompt` runs in interactive mode and waits for @claude mentions in comments. Her group uses both kinds, so she keeps an eye on token usage for each.